`x-order` is an example of a custom keyword that JSON Schema does not define. On Claude Opus 5.6 and Claude Sonnet 5.6, any such keyword in a structured outputs schema makes the Claude API return a 400:

```json
{"type": "string", "x-order": 1}
```

These keywords are not always typed by hand. They can arrive through Pydantic's `json_schema_extra`, Zod's `.meta()` or an MCP server's schema. The SDKs leave them in place in strict tools (those with `strict: true`) and in raw schemas, so remove them yourself.